A Windows administrator runs Claude Desktop with Foundry as the inference provider. He wants employees to sign in to Entra ID through their browser instead of entering a device code, and he wants to control whether the native Microsoft 365 sign-in is used.

Claude Desktop v1.19367.0 (2026-07-07) added an enum MDM key for each choice. `inferenceFoundryAuthFlow` selects the Entra ID sign-in flow and takes `device-code` or `browser`. `microsoftAuthBroker` controls the Microsoft 365 native sign-in broker and takes `auto` or `disabled`.

In JSON configuration the two keys land in separate objects:

```json
{
  "inference": {
    "credential": {
      "authFlow": "browser"
    }
  },
  "authentication": {
    "microsoftAuthBroker": "auto"
  }
}
```

From v1.25927.0 (2026-08-04), a bootstrap server could also deliver `microsoftAuthBroker`.